Riders of a bike-share scheme report faults in their own words, and a Go service routes the reports to mechanics. Adding Claude with AWS credentials, the developer has seen Python examples with an empty constructor and wonders what the Go version takes.

The Go client for Claude Platform on AWS, the Anthropic-operated service on AWS infrastructure, takes two arguments: a context and a config struct. The SDK is installed first:

```bash
go get github.com/anthropics/anthropic-sdk-go/v2
```

The AWS client lives in the `aws` subpackage, imported under the alias `anthropicaws`:

```go
import anthropicaws "github.com/anthropics/anthropic-sdk-go/v2/aws"
```

The constructor call is:

```go
anthropicaws.NewClient(ctx, anthropicaws.ClientConfig{})
```

An empty `ClientConfig{}` leaves the AWS region and Claude workspace ID to the environment, so `AWS_REGION` and `ANTHROPIC_AWS_WORKSPACE_ID` must be set; neither has a default. Requests then use bare model IDs like `claude-sonnet-5-6`.